After finishing a long essay, a newsletter writer named Hana wants it turned into posts for several platforms, and she does not know which part of her social-media toolkit handles a job with that many steps. In the Antwork plugin for Claude, the skill named `antwork` covers this case. Its marketplace listing calls it the router for the Antwork social-media toolkit. It is meant for when a user wants a multi-step Antwork workflow run through the plugin's MCP connector, the included connector to api.antwork.io. The listing's examples of such workflows include a content calendar, repurposing one piece across platforms and a campaign. Hana's request is the second of these.